**Three Intuit Tools in Claude Compared**

As of December 8, 2026, three tools link Claude to QuickBooks: the earlier QuickBooks connector, the QuickBooks in Claude plugin, and the Intuit Accountant Suite plugin.

| Tool | What it covers | Status on December 8, 2026 |
|---|---|---|
| QuickBooks connector | Reports, invoicing, and payroll lookups | Already existed |
| QuickBooks in Claude plugin | Adds read and write access to the general ledger | Launched that day |
| Intuit Accountant Suite plugin | All of an accountant's clients' books in one place | Launched that day in beta in the U.S. |

The general ledger is the master record of a business's transactions, and access to it is what the QuickBooks in Claude plugin adds beyond the connector. Business owners using this plugin can have Claude categorize transactions, reconcile accounts, manage bills, and draft reminders for invoices that are overdue.

The Intuit Accountant Suite plugin serves accountants, who can apply their firm's own standards of practice across clients. Claude can help with routine work such as categorizing transactions and reconciling statements.

Both plugins put a person's approval ahead of saving. The owner reviews and approves changes in QuickBooks in Claude, and the accountant approves them in Intuit Accountant Suite. For QuickBooks in Claude, actions are recorded in QuickBooks, where the books stay. A traceable ID ties each change to the conversation behind it, showing what Claude proposed and what was approved. Users decide what to share with Claude and can disconnect the plugin at any time.